**I've written the same call-Claude, run-tools, append-results loop in several Python projects. Does Anthropic's SDK have anything that does it for me?**

Yes: the tool runner, a beta helper called as `client.beta.messages.tool_runner()` in the Python SDK. It takes the place of the hand-written agentic loop and internally handles error wrapping, result formatting and conversation management. Decorate ordinary functions with `@beta_tool`, which derives the input schema from the signature, pass them as `tools`, and call `.until_done()` for the final message.

```python
import json

import anthropic
from anthropic import beta_tool

client = anthropic.Anthropic()


@beta_tool
def list_calendar_events(date: str) -> str:
    """List all calendar events on a given date.

    Args:
        date: Date in YYYY-MM-DD format.
    """
    return json.dumps(
        {"events": [{"title": "Existing meeting", "start": "14:00", "end": "15:00"}]}
    )


final_message = client.beta.messages.tool_runner(
    model="claude-opus-5-6",
    max_tokens=1024,
    tools=[list_calendar_events],
    messages=[{"role": "user", "content": "What do I have on March 30, 2026?"}],
).until_done()
```